**Q: What happens if the Claude for Manufacturing dashboard publishes fine but saving the day's data fails?**

A: In that case the page is updated but its history is not, and the plugin's live-dashboard rules tell the skill to report both facts. The example wording is: "Updated the dashboard; the record for 2026-08-31 was not stored, so the trend will show a gap for that day until this day is re-run." The trend draws on records kept in the artifact's own database, so the missing record appears as a gap. Re-running that day writes the record under its key and fills the gap.